Fixing what Claude remembers in a Slack channel doesn't require admin rights: any channel member can ask Claude Tag, Anthropic's Claude app for Slack, what it has noted there and tell it to change or remove a note. Owners have direct access to the notes of a workspace or channel and can read, edit, or delete them. One route is the **Activity** page's **Memory** tab. The other starts at **Claude's access > Channels**, where the workspace's page, or the page of a channel with its own memory, offers **View memory files** in its **⋯** menu.